**Decision guide: does fast mode fit this Claude workload?**

*Is the complaint about generation rate or the initial wait?* Fast mode raises output tokens per second (OTPS) by up to 2.5x over standard speed. It does not address time to first token (TTFT), the delay before output begins. A coding tool that streams long refactors fits well, since streaming is supported and shows the OTPS gain most clearly. A product bothered mainly by the opening pause needs a different remedy.

*Is the goal better answers?* Then fast mode is the wrong lever. The model is identical and only the inference configuration is faster, so capability neither rises nor falls. What the premium price buys is speed.

*Does the model have fast mode?*

| Model | Fast mode status |
| --- | --- |
| Claude Fable 5.2, Claude Mythos 5.2, Claude Opus 5.5 | Available |
| Claude Opus 5.6 | Available on Claude Models on Google Cloud (Anthropic managed) and (Google managed) |
| Claude Opus 5 | Research preview |

*Is the platform supported?* Fast mode runs on the Claude API, both Claude Models on Google Cloud offerings (Anthropic managed and Google managed), and Microsoft Foundry. Status is set per model, so the pairing of model and platform has to be confirmed. Certain models additionally need the `fast-mode-2026-02-01` beta header in Messages API calls.

*Does it affect zero data retention (ZDR)?* The speed setting has no bearing on whether ZDR applies. Fast mode is ZDR eligible and goes through the same Messages API endpoint, and restrictions apply to Covered Models.